**Startup rejects a leftover setting**

A release of self-hosted Claude Managed Agents may not have every setting found in your configuration. When the release being started meets one it lacks, the log names it in a message like `'server' has invalid keys: {setting}`. Removing that named setting and repeating the command you just ran is the fix. Kubernetes operators will find the entry in the server values file, under `server.config`.